Additional tool use tokens on the Claude API have three origins apart from the system prompt that the API includes automatically to enable tools:

- The `tools` parameter in requests, which holds tool names, descriptions and schemas.
- `tool_use` content blocks, the structured calls that Claude makes, which count in both requests and responses.
- `tool_result` content blocks, which return a tool's output to Claude and count in requests.

The per-model token counts for the automatic system prompt leave all three out, so those counts describe only part of the overhead.